A small agency builds assistants for several bakery and café clients, and its lead developer, Nour, wants each client to have a separate container for remembered information. She is sketching a Go interface to create, read, change and retire those containers, and she needs to know how many result types it must handle.

The beta resource `client.Beta.Bedrock.MemoryStores` in the Anthropic Go SDK (anthropic-sdk-go) covers the four operations. `New` calls POST /v1/memory_stores. `Get` calls GET /v1/memory_stores/{memory_store_id}. `Update` calls POST /v1/memory_stores/{memory_store_id}. `Archive` calls POST /v1/memory_stores/{memory_store_id}/archive.

```go
// Params types: anthropic.BetaBedrockMemoryStoreNewParams,
// anthropic.BetaBedrockMemoryStoreGetParams,
// anthropic.BetaBedrockMemoryStoreUpdateParams,
// anthropic.BetaBedrockMemoryStoreArchiveParams
store, err := client.Beta.Bedrock.MemoryStores.New(ctx, newParams)
store, err = client.Beta.Bedrock.MemoryStores.Get(ctx, memoryStoreID, query)
store, err = client.Beta.Bedrock.MemoryStores.Update(ctx, memoryStoreID, updateParams)
store, err = client.Beta.Bedrock.MemoryStores.Archive(ctx, memoryStoreID, body)
```

All four return `*anthropic.BetaManagedAgentsBedrockMemoryStore` with an error, so one result type serves these methods in her interface.